**Q: Surely Claude Platform on AWS is just Bedrock under another name? I was going to reuse my Bedrock client in PHP.**

The Anthropic PHP SDK treats them as separate platforms. Claude Platform on AWS has its own class, `Anthropic\Aws\Client`, which is available in beta. It needs `aws/aws-sdk-php` as a soft dependency, so make sure that package is installed in your project.

You also have to identify the workspace, in one of two ways. The first is the `workspaceId` named argument:

```php
// $workspaceId holds your workspace ID
$client = new Anthropic\Aws\Client(workspaceId: $workspaceId);
```

The second is to set `ANTHROPIC_AWS_WORKSPACE_ID`. The classes `Anthropic\Bedrock\Client` and `Anthropic\Bedrock\MantleClient` are for Amazon Bedrock (`bedrock-runtime` and `bedrock-mantle`, respectively).